**Q: My Zoom webhook integration is broken and I don't know where to begin. Is there a sensible order for checking things?**

The Zoom plugin in Anthropic's knowledge-work-plugins repository has a "Webhooks 5-Minute Preflight Runbook" that lays out eight numbered steps to run before deep debugging:

1. Confirm endpoint reachability.
2. Confirm signature verification.
3. Confirm URL validation handling.
4. Confirm event subscription setup.
5. Confirm the processing pattern.
6. Run quick probes.
7. Consult a fast decision tree, which maps symptoms to likely causes.
8. Apply the retry and idempotency guardrail, which keeps handlers safe to re-run.

The first five steps confirm parts of your setup. The last three give you tests, a symptom lookup and a rule for handling repeated deliveries.